The singleton hierarchy of the Zoom Windows Meeting SDK is described as a "navigation map" by the guide in the partner-built Zoom plugin, in Anthropic's knowledge-work-plugins repository. Its summary has three steps: start at a service, drill down to the needed feature, then call methods. Deeper levels offer more specialized operations. Creating a breakout room shows the pattern, with `meetingService` as the `IMeetingService`; only hosts get a valid creator, so the pointer is checked.

```cpp
IMeetingBOController* boCtrl = meetingService->GetMeetingBOController();
IBOCreator* creator = boCtrl->GetBOCreatorHelper();
if (creator) {
    creator->CreateBreakoutRoom(L"Room 1");
}
```